`client.beta.sessions.events.list` is the Ruby SDK method that returns the events recorded for a Claude Managed Agents session. It takes the session ID as its positional argument. Calling it is the polling alternative to holding an event stream open. The results arrive in pages, and chaining `auto_paging_each` onto the call runs a block once per event across all of those pages. Each event exposes a `type` and an `id`.

```ruby
client.beta.sessions.events.list(session.id).auto_paging_each do |event|
  puts "#{event.type}: #{event.id}"
end
```